**Legacy ZDR: the arrangement versus the workspace**

A Legacy Zero Data Retention (ZDR) arrangement held by an organization doesn't guarantee where Sealed Safety Data goes right after a bucket is selected for Enterprise Frontier Safeguards (beta, Claude Platform). That data, made up of encrypted prompts, responses, and model reasoning, might still reach Anthropic-managed storage until the selection takes effect. The result differs for an existing workspace on **Legacy ZDR** that gets its first bucket. During the same period, Anthropic retains no more of that workspace's data than on Legacy ZDR.